Unreal Engine Skills, a Claude Code plugin for controlling Unreal Editor, includes a SessionStart hook. The hook auto-detects Unreal projects, and engine source trees count among what it recognizes. According to the plugin's claude.com listing, it then injects context so that Claude defaults to Unreal Engine (UE) conventions, with UObject patterns, Slate UI and UHT reflection given as examples.